A team lead collects puzzled reports: two developers return to old Claude Code conversations, one gets the previous approval behavior back and the other doesn't. The explanation is that the permission mode of a resumed session depends on the route taken. Claude Code has separate rules for five routes:

- a direct terminal resume without `-p`, such as `claude --continue`
- a non-interactive run, `claude -p --resume` or `claude -p --continue`
- the VS Code extension's chat panel
- the session picker at launch
- `/resume` inside a session

Her first question to each developer should therefore be how they resumed. Those rules matter only when Claude Code loads the conversation from its transcript, the saved local file. Opening a background session that is still running is different: that session keeps whichever permission mode it is in.